One part can carry different quality clauses for different customer programs, and in that case the variation is shown and the sets are never merged. The clauses must also be at current revision, which counts as much as it does for the drawing. They span lot traceability, retention, change notification, right of access, certificate of conformance, PPAP submission level, first article inspection, material certs and certifications. These rules for a supplier RFQ (request for quote) come from `supplier-quote-request` in Anthropic's Claude for Manufacturing plugin, which points to `reference/quality-clauses.md` for this step.